The backend of a recipe-planning app starts Claude Managed Agents sessions on behalf of its users. A developer wants to look in on one particular run from his terminal, but he isn't sure how to point the tooling at it.

With the ant CLI (version 1.32.0 or later), a session is selected by its ID, passed as the argument to `ant beta:sessions connect`. The session has to be one in his workspace.

```bash
ant beta:sessions connect sesn_011CZkZAtmR3yMPDzynEDxu7
```

There are three places to copy the ID from. The response returned when the session was created contains it. The Claude Console shows it too. From the terminal, he can find it by listing sessions:

```bash
ant beta:sessions list
```

Once he passes the ID, the command loads that session's transcript and follows it live.